**Deploy components, environments and rollbacks from Claude**

For release and rollback work, Claude can draw on seven deployment tools. Four are named for deploy components: `get_deploy_component`, `list_deploy_components`, `list_deploy_component_versions` and `rollback_deploy_component`. Two are named for environments: `get_deploy_environment` and `list_deploy_environments`. The last is `list_deployments`. The set comes with the CircleCI connector on the Claude marketplace, served by the remote CircleCI MCP Server that CircleCI hosts.